**Who can change an end customer's EFS key and bucket settings**

Admin role in the platform's Anthropic organization is the requirement for updating the settings of a key and bucket that an end customer holds. Either a user or a service account qualifies, and its access token authenticates the update. A 404 response to the calls is a matter to raise with the account team. These calls belong to the beta data controls API, used by platforms offering Enterprise Frontier Safeguards (EFS) on Claude Models on Google Cloud (Google managed).